The consolidated dataset contract of the claude-for-manufacturing plugin tells a skill what to do when the joined dataset and a raw export disagree on a count: say so rather than choose. The discrepancy is a finding about the export. The skill reports both numbers, names which is which, and lets the plant say which system is right. Citing `absent-is-not-zero.md`, the contract calls quietly resolving the discrepancy the failure mode, because "a supervisor reading one number never learns there were two."